Amara is building a reviewer agent that should find earlier cases resembling a new one. Her first similarity query kept returning other open cases, which are no use as precedent.

The vector search builder in the Claude Cookbook's MongoDB Atlas recipe for Claude Managed Agents handles this. The Python function `build_vector_pipeline` emits a `$vectorSearch` stage with a status filter that defaults to the decided statuses, followed by a `$project` stage:

```python
{
    "$vectorSearch": {
        "index": vector_index,
        "path": "embedding",
        "queryVector": qvec,
        "numCandidates": candidates or max(50, limit * 10),
        "limit": limit,
        "filter": {"status": {"$in": list(status_in)}},
    }
}
```

The stage compares the query vector `qvec` against each document's `embedding` field. Unless Amara passes `candidates`, it considers ten times the limit, with a floor of 50, so `limit=3` yields 50 candidates. Passing a different `status_in` changes which cases qualify. She runs the pipeline with `pymongo` behind a custom tool.